A technical writer named Ingrid is converting runbook notes into Jira Cloud ticket descriptions. Her notes have section titles, a code sample and a caution box, and she needs to know what building blocks exist.

Jira stores descriptions in Atlassian Document Format (ADF), a JSON tree of nodes. The jira-api skill in Anthropic's claude-tag-plugins repository lists the common block nodes: `paragraph`, `heading` (attrs `{level:1..6}`), `bulletList`, `orderedList`, `listItem`, `codeBlock`, `blockquote`, `rule`, `table`/`tableRow`/`tableCell`, `mediaSingle` and `panel`. A panel's `panelType` is `info`, `note`, `warning`, `error` or `success`, so her caution box becomes a `warning` panel and her titles become headings.

Inline styling uses marks: `strong`, `em`, `code`, `strike`, `underline`, `link` and `textColor`. Her code sample names its language in attrs:

```json
{"type": "codeBlock", "attrs": {"language": "python"}, "content": [{"type": "text", "text": "print(1)"}]}
```